A board-game café is building a rules referee, and the prototype keeps the referee's instructions and each table's conversation in one tangled record. Fixing a typo in the instructions means digging through chats.

Managed Agents (beta) on Claude Platform keeps these as two kinds of object:

- **Agent**: the persisted configuration. It holds the model, the system prompt, tools, MCP servers and skills.
- **Session**: one run that references an Agent. It streams events back to the café's app, and the app sends user messages and tool results into it.

The referee's setup therefore becomes one Agent, created with `POST /v1/agents`. Each table that opens a rules dispute gets its own Session through `POST /v1/sessions`. A player's question goes in as a user message, and when the app has a tool result to return, that goes into the same Session.